A technical writer, Hye-jin, keeps her manual in one folder and a style glossary in a sibling folder. Working in Claude Code's Manual mode, she gets a question every time Claude opens the glossary, so she has started copying files across by hand.

She is meeting the working directory boundary. In Manual mode, Claude Code asks before its file tools read or write outside the folder where it was started and that folder's subfolders. Some of its own files, such as auto memory files, are exempt and are read and written without asking. To let Claude read the glossary without the prompt, she adds that folder as an additional directory.

The boundary is a permission prompt and nothing stronger. A Bash command that Hye-jin approves can still write to any location her user account can. Restricting Bash at the operating system level takes sandboxing, configured with `/sandbox`.